Context-budget concern is a rare behavior of Claude Fable 5 in very long sessions. The model may suggest starting a new session, offer to summarize and hand off, or trim its own work. The most frequent trigger is a harness (the application code that runs the model) showing it a countdown of remaining tokens. Where possible, avoid surfacing explicit context-budget counts to the model.